**GitLab or a self-hosted server as `repository_url`**

*Our Claude Enterprise plugin marketplace lives on a self-hosted Git server on port 8443. Can the Plugins API check it by URL if I put a token in the link?*

No. `POST /v1/organizations/plugin_marketplaces/validate_repository` reads public GitHub repositories only, and your URL would get a `400` on three counts: wrong host, wrong port, and embedded credentials. `repository_url` must look like `https://github.com/{owner}/{repo}`. A trailing `.git` is fine, but a longer path such as `/tree/main` is refused, as is any port besides 443 or 80. You also get `400` when `repository_url` is absent or exceeds 2,048 characters, when the body isn't a JSON object, or when it holds a field other than `repository_url` and `ref`. For another host, zip the marketplace directory and send it to `validate_archive`.